Figures left on screen in the Claude for Government portal's **Usage** tab can be out of date, because the open page never updates on its own. To get current numbers, the user selects the refresh icon beside **Last updated**. To find out whether a 5-hour or 7-day window is active, the user reads the line under its label: a running window is marked **Resets …**, and when no window is running the text is **Starts when a message is sent**.